Volunteers for a birdwatching society have scribbled a decade of sighting notes, and a developer is building a tool that turns them into tidy records with Claude Opus 5.5. Nobody is waiting on any individual answer. The treasurer asks how much cheaper it would be to submit the work in bulk, and wants a number she can verify.

The Message Batches API suits this job, and the batch discounts are listed in the full price list on the Claude Platform Pricing page, https://platform.claude.com/docs/en/about-claude/pricing.

For Claude Opus 5.5, the Batch API discount is 50% on both input and output. Base prices are $4 per million input tokens and $20 per million output tokens, so batch work comes to $2 and $10. The developer multiplies those by the estimated token counts and sends the treasurer the Pricing link alongside the total.